The 3-statement-model skill in Anthropic's anthropics/financial-services repository lists, in its formatting reference, the total and subtotal rows to set in bold. For the Income Statement (P&L) tab they are Gross Revenue, Total Cost of Revenue, Gross Profit, Total SG&A, EBITDA, EBIT, EBT and Net Profit After Tax. For the Balance Sheet tab they are Total Current Assets, Total Non-Current Assets, Total Other Assets, Total Assets, Total Current Liabilities, Total Non-Current Liabilities, Total Equity, and Total Liabilities and Equity. The lists are non-exhaustive.